The S&P Global plugin's `earnings-preview-single` skill gives Claude one rule for stock returns over the YTD (year-to-date), 1-year, 30-day and 90-day windows. Claude finds the common first date across all tickers in `prices.csv` and computes returns from that date. In the skill's sample output, tickers D and DUK share one base date:

```
D,yoy_return,+17.6%,(end-start)/start,"end=65.46,start=55.67,base_date=2025-02-19"
DUK,yoy_return,+13.0%,(end-start)/start,"end=126.32,start=111.79,base_date=2025-02-19"
```